Broken gray "Show Image" placeholders appear in a chat message when Canva thumbnails are embedded as markdown images in this form:

```
![](design.canva.ai/...)
```

The cause is expiry. Those links come from Canva's autofill response, are authenticated CDN URLs with a short life, and stop working within minutes, before the message renders. That explanation, along with a rule that Claude never re-embed URLs from `design.canva.ai`, is found in the gotchas file for canva-creator, a skill in Anthropic's small-business plugin.